**Q: I've heard header-based routing for MCP was simply better on every count. Did the designers admit any downside compared with URL paths?**

They admitted two. SEP-2243, the MCP proposal created 2026-02-04 that mirrors JSON-RPC fields into HTTP headers for the Streamable HTTP transport, credits path-based routing with framework simplicity and with logging. Many web frameworks, including Flask, Express, Django and Rails, have built-in support for routing by path with minimal configuration. URL paths are also typically logged by default, which makes debugging easier.

The proposal gave up those advantages and chose headers for backwards compatibility and for the benefit to network infrastructure. SEP-2243 is Final and preserved as a historical record, with the current MCP specification as the authority.